An uninterrupted application is the goal when a Claude model is deprecated, since the model works only until it retires and requests fail afterward. Several habits serve that goal: watching Anthropic's deprecation documentation regularly, testing thoroughly on newer models long before the retirement date, changing code promptly, and asking the support team when help is needed. The move must cover all usage and finish before the deadline. Its destination can be any active model, meaning a fully supported one, or the model Anthropic designates as the recommended replacement.